**Why some batch results should be read without delay**

Leaving an ended Claude Message Batch unread for long carries a risk in one setup: some of its `succeeded` results can be turns that paused partway, and the token needed to resume them can expire shortly after the batch finishes. Code that collects results should look for a pause and resume those turns quickly. The setup in question is a Message Batches API request that uses Resumable Messages.